**Answering an MCP task's question in a cloud session or chat**

An MCP task, a long job that a Model Context Protocol server runs itself, can ask you a question in a Claude Code cloud session or a claude.ai chat. Select **Allow** if a permission prompt appears, then answer in the form that opens. If the prompt is denied or the form closes before you answer, the task keeps waiting, so ask Claude to show the question again. Answering isn't possible in the **Cowork** option, cloud scheduled tasks, or scheduled recurring work.